Technology for Programs is a team at the International Rescue Committee (IRC). Kristy Crabtree, its global lead, told Anthropic in a customer Q&A that it works with the IRC's global practice leads on priority projects that have identified a way technology can help drive, deliver, measure or scale a program. She explained that technical units at IRC headquarters drive the global practice areas: malnutrition, immunization, contraception, cash assistance, anticipatory action, early education, infectious disease control, violence prevention, social work and crisis.